**What can a single Claude plugin contain?**

A plugin is an installable package for Claude, and one plugin can hold four kinds of components:

- Skills: written instructions that Claude loads when a task calls for them.
- MCP connectors: connections that let Claude read from and act in an external service.
- Commands: these you run by name.
- Agents: Claude delegates parts of a task to these.

Where you use the plugin affects which components work. In chat you can use a plugin's skills, commands, and connectors, while Cowork and Claude Code also run its agents.